**Design note: roles and ordering in the Claude Enterprise MCP tunnel compromise response**

*Threat.* An intruder with the connect token plus a certificate's private key from the tunnel stack can stand up a proxy trusted by Anthropic, through which the organization's requests become readable. The response ends the tunnel's life and puts a replacement in its place.

*Two people, one start.* An Owner (Owner or Primary Owner) opens with archiving and handles the steps assigned to the Owner. The engineer who runs the stack opens with saving the logs, handles the remaining steps, and runs the commands in every cluster and host.

*The archive is a gate.* Past log saving, the engineer proceeds only for an archived tunnel, with the check of each tunnel as the exception. Stopping the stack in particular has to follow the archive, as soon as it happens and never ahead of it. If the legitimate stack goes down first, the attacker's tunnel client could be the only one still connected. The stop commands cut calls that are open.

*The archive is irreversible.* Selecting **Archive** in the tunnel's three-dot menu under **Organization settings > Tunnels** closes its connections for good, and connectors have to be added again with new URLs.

*Not every incident reaches the archive.* If the only possible compromise is an Owner's account, each tunnel is checked first, and just those with an unknown certificate or token are archived. When no tunnel has one, the Owner tells the engineer and the response ends.